`footerLinksRegexes`, the Claude Code setting for clickable footer badges, takes an array of objects. Each object has `type` set to `"regex"`, a `pattern` regex, a `url` template, and an optional `label`. Any `{name}` placeholder in `url` or `label` is filled from the named capture group of that name in `pattern`. The scope is user or managed settings. The key is unset by default, so no badges render.

```json
{
  "footerLinksRegexes": [
    {
      "type": "regex",
      "pattern": "\\b(?<key>PROJ-\\d+)\\b",
      "url": "https://issues.example.com/browse/{key}",
      "label": "{key}"
    }
  ]
}
```